**Why `SendMessage` returned `Not sent`**

A result starting with `Not sent` under Claude's `SendMessage` call, followed by a reason, is what Claude Code shows when the target session can't accept messages from your other sessions. Either the target lacks cross-session messaging or it has `crossSessionInbound` set to `refuse`, and the text never left your machine. The fix belongs in the target session; once it's made, the session becomes reachable and later listings are clear. Until then, its row in `/list-agents` reads `can't receive cross-session messages (off in that session)`.